**Post-tool-use hook**

A post-tool-use hook in Claude Code can lint and type check after every edit that Claude makes. Hooks are checks wired into Claude Code that fire on every run, whether or not you remember to ask for them, so this one suits unsupervised work. It pairs with a stop hook, which runs the tests and refuses to end the turn on a failure.